**Who speaks in Anthropic's Leadership in Engineering guest lectures, and can I cite what they say as Anthropic's position?**

The speakers are invited guests, and their remarks should be attributed to them personally. For the webinar series "Guest Lecture Series: Leadership in Engineering," Anthropic invited leaders who have built and scaled engineering organizations at what it calls "some of the world's most influential technology companies." They were asked to share the lessons that have helped them lead through the shift that AI is bringing to engineering leadership, with open discussion afterward. The series page on claude.com carries an explicit disclaimer: "Views expressed are the speakers' own, not Anthropic's." If you quote a talk, name the speaker as the person making the claim.